**One of my builds hung forever behind a Claude async tool, and after shutdown a spawned compiler process was still alive. What should I have done?**

Two things, both in your own code. Give slow work a time limit so that every call ends. An async tool call on the Claude Messages API is answered first with a running result, and it stays running until your application supplies a final one.

Then check that your cleanup code can really stop the work, child processes included. Anthropic's Python example shuts down with `stop.set()` and `executor.shutdown(wait=False, cancel_futures=True)`, but its slow tool is only a stand-in that sleeps for 10 seconds. When you swap in a real build, verify that shutdown also reaches the processes that the build launches.